# Forum Thread: "My Ruby client class doesn't exist"

**Original post**

I ran `gem install anthropic aws-sdk-core` to use Claude Platform on AWS, the Anthropic-operated route to Claude through AWS. This line raises a `NameError`:

```ruby
client = Anthropic::AwsClient.new
```

A colleague's PHP service connects without trouble, and his namespace says `Aws`. What did I miss?

**Accepted answer**

The two SDKs capitalize the name differently. Ruby writes all three letters in capitals, so the class is `Anthropic::AWSClient`, and `AwsClient` is a `NameError`. Supply the AWS region and the workspace ID (the value that routes requests to your Claude workspace) as keyword arguments:

```ruby
client = Anthropic::AWSClient.new(aws_region: "...", workspace_id: "...")
```

You can drop both arguments and call `Anthropic::AWSClient.new` once `AWS_REGION` and `ANTHROPIC_AWS_WORKSPACE_ID` are in the environment. Neither value has a default fallback.

Your colleague's PHP class is `Anthropic\Aws\Client`, installed with `composer require anthropic-ai/sdk aws/aws-sdk-php`. Don't copy his argument names either, because PHP uses camelCase named arguments:

```php
$client = new Anthropic\Aws\Client(awsRegion: '...', workspaceId: '...');
```

With the same two environment variables set, `new Anthropic\Aws\Client()` works with empty parentheses.

**Follow-up from the poster**

The class resolves now. Since this runs through AWS, should my model name start with `anthropic.`?

**Reply**

No. That prefix belongs to Amazon Bedrock, a separate service that AWS runs. In Ruby and PHP alike, Claude Platform on AWS takes the plain first-party ID, such as `claude-sonnet-5-6` or `claude-opus-5-6`, with no provider prefix.